**Which clicks attach a verified encryption key to a Claude Platform workspace, and what confirms it worked?**

Know first that attaching a customer-managed encryption key (CMEK) is irreversible: the key can't be removed from the workspace or replaced. On the Data retention page of the Claude Console:

1. Select the workspace from the dropdown menu at the top.
2. Choose the key under **Encryption key** and click **Save**.
3. Tick the checkbox confirming that you have read the CMEK documentation.
4. Click **Confirm**.

The Console responds with **Workspace settings updated.** The second sign comes from your cloud provider, whose audit log shows Anthropic's calls to the key once the key takes effect. For Google Cloud KMS, turn on Data Access audit logs (Data Read and Data Write), which are off by default.